`IZoomVideoSDKAudioSender::send()` is the Zoom Video SDK method a virtual mic uses to deliver custom audio, and it returns a `ZoomVideoSDKErrors` value. It takes three arguments: `data`, the PCM audio buffer; `length`, the size of that buffer in bytes; and `sampleRate`, which must be 32000. The Zoom plugin's Windows "Send Raw Audio" example documents this signature:

```cpp
ZoomVideoSDKErrors send(
    char* data,        // PCM audio buffer
    unsigned int length,    // Buffer size in bytes
    int sampleRate         // Must be 32000
);
```